Standardizing one kind of integration across an entire ecosystem of software is the idea behind the Model Context Protocol (MCP), which applies it to bringing extra context and tools into AI applications. A similar approach exists for development tools, where adding programming language support follows a common standard. That standard, from which MCP draws some of its inspiration, is the Language Server Protocol.